**No folder to look at**

Adaeze, a product manager who occasionally ships small site fixes, saved her publishing steps on her claude.ai account under the name `deploy`. In Claude Code she normally works out what to type from a folder or file name in the project, but she never created one for these steps.

Her instructions are a skill synced from claude.ai to Claude Code, and that kind of skill follows its own naming rule. Its command name is the skill's name on the claude.ai account. The account skill `deploy` is therefore invoked like this:

```
/deploy
```

That holds while no other command uses the name. If a repository she opens contains `.claude/commands/deploy.md`, for example, that file also produces `/deploy`, and she can't assume the short command reaches her account skill there.